# Decision guide: where a Claude apps gateway lives

Settle the gateway's address first and its hosting platform second, because Claude Code checks the address when a user signs in.

## Which address?

*Choose a private address* if you can put the gateway behind an internal load balancer or VPN. Its hostname must resolve only to private addresses, such as RFC 1918 ranges or the carrier-grade NAT (CGNAT) range `100.64.0.0/10`. Users' machines can then be on any address.

*Choose a declared block* if your internal network runs on public IPv4 space that your organization owns. Name the block in the `gatewayInternalNetworks` managed setting. Claude Code accepts the gateway only when the user's machine and the gateway both fall within that block.

*Fall back to a private address* when no one block contains both, for instance when some laptops sit outside the range that holds the gateway.

## Which serverless platform, if any?

| Platform | Works? | Reason or condition |
|---|---|---|
| Cloud Run | Yes | Set `min-instances: 1` to avoid cold OpenID Connect (OIDC) discovery |
| Lambda | No | The gateway is a long-running HTTP server |
| Cloud Functions | No | The gateway is a long-running HTTP server |

## How many gateways?

Count your OIDC issuers, meaning the identity provider endpoints that sign your developers in. Serving more than one issuer calls for separate gateway instances. Every gateway is its own deployment with its own config, so the address and hosting questions above need an answer for each one.